**I never want a session to run past my dollar limit unattended**

*My plan for Claude Managed Agents: check `usage` in a loop and stop the session once cost crosses $5. Any better pattern?*

Set a session budget and drop the loop. A budget is a hard dollar cap on a session's spend, enforced at public list rates, and it's the intended way to limit spend. Its amount is given in cents, so "500" means $5.

Enforcement happens on the platform side. Consumption is priced continuously, and once the session's list cost reaches the cap, each thread is paused before its next model request. A `session.usage` event is emitted when a thread pauses at the budget. Managed Agents is in beta and takes the header `managed-agents-2026-04-01`.